**`MCPServer` in the Python MCP SDK**

`MCPServer` is the class that creates a server instance in the Python SDK for the Model Context Protocol (MCP), version 2.4.0 or higher. It is imported from `mcp.server`, and the weather example passes it a name, a `version` and `subscriptions=False`. Related imports sit in two other modules: `ToolError` in `mcp.server.mcpserver.exceptions`, and `CallToolResult`, `TextContent` and `ToolAnnotations` in `mcp.types`.

```python
from mcp.server import MCPServer
from mcp.server.mcpserver.exceptions import ToolError
from mcp.types import CallToolResult, TextContent, ToolAnnotations

mcp = MCPServer("weather", version="1.0.0", subscriptions=False)
```